Anthropic's case study of Clay, a platform that helps RevOps and growth teams run personalized sales outreach, listed three results from Clay's use of Claude. The first was hundreds of hours saved with automated data collection. The second was improved performance in generating copy and creative messaging, and the third was increased user satisfaction and engagement.